The output pane in a budgeting app went blank after a release. Requests to Claude still succeed, yet the calculation results never appear on screen. The release had changed one line in the request:

```diff
- "type": "code_execution_20250522"
+ "type": "code_execution_20250825"
```

That edit moved the app from the legacy version of the Claude API's code execution tool, which runs code in a sandboxed container, to a current version. The app's parser still searches for `code_execution_result`, the legacy response type for Python execution. On a current version, the API stops sending those older blocks and returns the Bash and file operation types in their place.

The fix is to review the parser so that it handles `bash_code_execution_result` for Bash commands and `text_editor_code_execution_*_result` types for file operations. Any application that reads responses programmatically needs this review when it leaves `code_execution_20250522`.